On a HIPAA-ready API organization, one Claude Platform feature remains usable while the data it sends to third parties falls outside Anthropic's Business Associate Agreement (BAA). Responsibility for lawful use by the workforce rests with the administrators who turn it on. This feature is External MCP. Its status differs from that of features such as the Batch API, which HIPAA-ready API users cannot access.